**`PermissionRequest` hook for waiting notifications**

A `PermissionRequest` hook in the Claude Agent SDK can tell a user that Claude is waiting for input. Added to the TypeScript AskUserQuestion HTML previews demo, the hook sends a Slack message, push notification or email whenever `canUseTool` is about to block. In that demo, `canUseTool` is the callback that holds the run until the browser answers an `AskUserQuestion` call. The notification is useful when the branding flow runs asynchronously and the user isn't watching the browser tab.